An engineering director at a travel booking company keeps one spreadsheet for who holds which key, another for spending, and a chat thread for everything else about the team's Claude Code use. He wants a single point of control.

An LLM gateway, a service the organization runs between Claude Code and its model provider, gives him one place to manage five things:

- **Credentials**: the provider key stays server-side, and developers hold gateway credentials.
- **Usage tracking**: usage is attributed by developer or team.
- **Cost controls**: budgets and rate limits are enforced centrally.
- **Audit logging**: every model request is logged.
- **Provider switching**: the provider changes in gateway configuration.

Switching providers without reconfiguring developer machines depends on the gateway exposing a single Anthropic-format endpoint regardless of upstream. The cost is that his organization operates the gateway and must keep it updated as Claude Code evolves.